**Our whole policy manual goes into every Claude API prompt. Cheaper way?**

*It's long, and most questions only touch one chapter.*

That's the right profile for moving the manual behind a tool or a skill, so Claude pulls in material when it needs it and the full text stops riding along on every request. Two conditions argue against the move. If a typical call uses most of the document and not just one section, keep it in the prompt. And if your eval starts missing cases that turn on rules the model now has to go looking for, the savings are costing you correct answers, so revert. Since your questions mostly hit a single chapter, try the change and rerun the eval, reading pass rate alongside cost per task.